**Where a smart report's action items live**

*Our Claude Enterprise smart report is long. Is there one place with what we should actually do next, and can I pass a single item to the engineering lead?*

Go to the Recommendations section, which gathers all of the smart report's suggestions into a single list. Among them are recurring workflows worth turning into skills, examples of complex work drawn from across the team, and rules to add to your code repository. For the handoff, share the finding as an artifact, which is how you send it to the people who can act on it. A suggested repository rule, for example, could go to your engineering lead that way.